# Worked example: how AP2 mandates gate a fraud review and leave a receipt

This example traces two transactions through the Claude Cookbook fraud-review agent, which runs on Claude Managed Agents with MongoDB Atlas (published June 22, 2026). AP2 mandates are the Checkout and Payment Mandate JWTs that the `verify_mandates` tool validates for signature, constraints and double-spend.

**First transaction: a clean approval.** Following its system prompt, the agent calls `get_transaction`, then `verify_mandates`, which passes. `hybrid_search_similar_frauds` supplies precedents, and `detect_fraud_ring`, run on the sender's `account_number`, finds nothing suspicious. Suppose the amount is $320 and confidence is high. The agent has one terminal call to make, `escalate` or `record_decision`, and this clear-cut case gets `record_decision` with an approval. After persisting the decision, the Python handler on the host runs this:

```python
if inp["decision"] == "approve":
    txn_doc = coll.find_one(
        {"transaction_id": inp["transaction_id"]},
        {"checkout_mandate_jwt": 1, "mandate_id": 1, "agent_pk": 1},
    )
    if txn_doc and txn_doc.get("mandate_id"):
        checkout_hash = hashlib.sha256(txn_doc["checkout_mandate_jwt"].encode()).hexdigest()
        store_mandate_receipt(
            db, txn_doc["mandate_id"], txn_doc["agent_pk"], checkout_hash, "approve"
        )
```

A receipt is written only for approvals of transactions that have a `mandate_id`. It combines that id, the `agent_pk`, the SHA-256 hash of `checkout_mandate_jwt` and "approve", and double-spend detection later draws on it.

**Second transaction: a failed mandate.** This time `verify_mandates` returns `double_spend_detected=true`. The hard gate applies: the prompt calls for `record_decision` with `decision="reject"` at once, and both the precedent search and the ring check are skipped. `valid=false` or `constraints_satisfied=false` would lead to the same rejection. No receipt is stored, because the decision is not an approval.